# Decision Guide: Choices Claude Faces Under report-builder

The report-builder skill in Anthropic's Small Business plugin builds repeatable reports for small business owners. Several of its instructions take the form of a condition and a prescribed response.

**Does the skill apply?**
It applies when the owner asks for a report, dashboard, KPI pack, metrics summary or recurring numbers. Examples range from "sales by location versus last year" to AR (accounts receivable) aging to labor as a percentage of revenue. The word "report" is not required: the description lists "can you track this every week" among its phrasings and says to reach for the skill when an owner simply names the metrics.

**Infer or ask?**
If the owner's wording reasonably settles a point, Claude is told to infer it. If a point is genuinely ambiguous, Claude asks. When several points are open, the questions go in one batch, not one at a time.

**Which ledger?**
- *One ledger connected.* Use whichever it is among MYOB, NetSuite, QuickBooks, Xero and Zoho Books. The ledger supplies P&L (profit and loss) lines, revenue, expenses, AR aging, AP (accounts payable), and class and location splits.
- *The ledger is MYOB.* Expect only P&L, AR and payables, going back three financial years.
- *Two ledgers connected.* Ask which is the source of record and take the totals from that one.

**What if nothing is connected?**
The report still gets built. The skill counts this as a supported path and has Claude request a CSV or XLSX export, then produce the identical report from the file. The suggested wording is: "I don't see a connected data source. Export the sales report from your system and drop it here — I'll build the same report from that."